**My sample MCP server runs in a container called hello-mcp on port 9000. I assumed I'd have to publish that port and hand Claude a URL with hello-mcp in it. Is that right?**

Neither step is needed. With MCP tunnels on Claude Platform, a research preview feature, nothing listens on a public port, and the hostname that Claude uses comes from the route key in the tunnel proxy's config. The Docker Compose quickstart has this route:

```yaml
routes:
  echo: http://hello-mcp:9000
```

The key `echo` is the subdomain, and the value is the sample server's container and port. Claude therefore reaches the server at `https://echo.<your-tunnel-domain>/mcp`, where the tunnel domain looks like `abcd1234.tunnel.anthropic.com`.